**What runs when someone types `/expense-reports:summarize`**

Typing a name like `/expense-reports:summarize` in Claude Code or Cowork runs instructions that a Claude plugin, here `expense-reports`, supplies in one Markdown file. Chat treats the same file differently: it's loaded as a skill, which Claude uses when it suits the task at hand. The file's frontmatter holds a `description`:

```markdown
---
description: Summarize this month's expense reports
---
```

Stored in the plugin's `commands/` directory, this kind of component is a plugin command.